To save time, a solo developer of a fantasy-football stats app copies one `.env` file to every machine. It now sits on the server where his agent runs shell commands, and it contains his Claude API key.

That placement is a mistake with self-hosted sandboxes in Claude Managed Agents (beta). The environment worker, the process on that server, executes the agent's tool calls locally, and those calls could read the key. Keep the Claude API key off the worker host.

The key belongs on his own machine, where he uses the `ant` CLI or an SDK to create sessions and read queue stats. With `ANTHROPIC_API_KEY` set there, Python code like this works:

```python
client = anthropic.Anthropic()
stats = client.beta.environments.work.stats(environment_id)
```

On the Claude API, the server gets a different credential: an environment key generated in the Claude Console, which authenticates the worker to its queue.